The `started_by_user` field is meaningful only on agent-owned remote sessions in the Compliance API, whose session endpoints are limited to Claude Enterprise organizations. There it identifies the human who started the session, provided that one is recorded. A Claude Tag session can therefore show `null` in this field. On user-owned sessions, the value is `null` in every case.